Users of Oleg's streaming chat widget report that a reply occasionally prints its opening paragraphs twice. His Python backend continues unfinished replies automatically, uses the `fallbacks` request param for refusals, and displays whatever `text_stream` yields.

The duplication comes from how the beta `BetaAutoResumeMiddleware` in the Anthropic Python SDK interacts with fallbacks. With auto-resume on, a fallback model starts the text again instead of continuing it, so text before a `fallback` block can be repeated after it.

`text_stream` yields only text deltas and does not include the `fallback` block, so Oleg can't see the switch there. He makes three changes:

1. Iterate over the stream's events instead of `text_stream`.
2. When the `fallback` block arrives, clear the reply's displayed text since the last tool result.
3. Send the history back unchanged, because the clearing applies to the display only.